**What a Claude Approvals classifier is**

A classifier in Claude Approvals (public beta, Team and Enterprise plans) consists of a name, a question, and the set of answers it can give. Its question concerns the change in a pull request, such as whether Code Review passed or how risky the change is. A rule in the policy file can be made to depend on the answer. One such rule might require two people to approve, dropping to one person when the classifier rates the change as low risk.